Three clusters at a property management firm carry traffic for a maintenance-request assistant, and all three share one credential that is close to expiring. The developer wants to swap it without cutting off any cluster.

These clusters are installs of a Claude Enterprise MCP tunnel stack, and the credential is the connect token that the tunnel client reads at startup. Revoking a token disconnects every install that still uses it, so revocation comes last:

1. Ask an Owner or Primary Owner to create a new token and leave the old one active.
2. Switch each of the three installs to the new token.
3. Once no install uses the old token, have the Owner revoke it.

This sequence is for routine replacement. A token that has leaked calls for the leaked-credential response instead.